**Shift-click selection in Claude Code fullscreen mode**

Shift-click is a way to select text in Claude Code's fullscreen mode without dragging. It was added in version 2.1.345 on December 10, 2026. Click where the selection should start, then Shift-click where it should end. It works in terminals that pass Shift-clicks to Claude Code.